**Why a name appears twice at the bottom of a draft**

A real estate agent has an automatic Outlook signature. She notices that replies drafted for her end with a closing and her first name, and then the signature repeats her name underneath.

This is how the Claude for Outlook add-in (Pro, Max, Team, and Enterprise plans) usually ends drafts. If her style guide, which Claude writes from her sent mail when she allows it, records a sign-off, Claude usually uses that. With no guide, or a guide that doesn't say, Claude usually adds a short closing and her first name, even if Outlook adds her signature below it. If the guide says she doesn't sign off, Claude adds none.

To change how drafts end, she tells Claude, for example by asking it to leave out the closing.